Because an NCT number is assigned upon registration with ClinicalTrials.gov, a freshly drafted protocol shows `[TBD - to be assigned upon ClinicalTrials.gov registration]` in that row. Above it sits the Official Protocol Title, taken from the synopsis, and below it the Document Date, written as the current date in DD-MMM-YYYY format. These three rows form the markdown metadata table on the title page built by Step 2, Clinical Protocol Foundation, of the clinical-trial-protocol skill for Claude Code in anthropics/healthcare.